**Q: Claude task budgets: gotchas?**

There are three to plan for. A task budget is the token budget that Claude sees and paces itself against on the Claude API.

1. **A minimum exists.** A value below the documented floor is rejected.
2. **Very tight budgets can backfire.** They can produce refusal-like behavior, so a low value needs testing on your workload even when the API accepts it.
3. **Changes break caching.** Altering the budget in the middle of a task invalidates the prompt cache. Set it once, on the first request, and leave it unchanged for the rest of the task.

The feature is also in beta and is not offered on every current model, so check support for your model before you build on it.